**Replacing `--workspace-id` and `--base-url` on Google Cloud**

Moving an `ant` CLI script over to Claude Models on Google Cloud (Anthropic managed) changes which flags it should pass. The general `--workspace-id` and `--base-url` flags give way to a dedicated set. The workspace ID goes in `--google-cloud-workspace-id` and the base URL in `--google-cloud-base-url`. Two more settings cover the project and the location: `--google-cloud-project` and `--google-cloud-location`. Together, the four global flags are written as `--google-cloud-*`.